# The Life of a Claude Managed Agents Session

A session in Claude Managed Agents is a stateful resource. It continues to exist between requests, and a set of session operations lets you retrieve, list, update, archive, and delete it after creation. These operations are in beta under the header `managed-agents-2026-04-01`. The beta covers four platforms: the Claude API, Amazon Bedrock, Claude Platform on AWS, and Claude Models on Google Cloud (Anthropic managed).

At any moment a session reports one of four statuses:

| Status | What it tells you |
| --- | --- |
| `idle` | The agent is waiting for input. |
| `running` | The agent is actively executing. |
| `rescheduling` | A transient error occurred and a retry is happening automatically. |
| `terminated` | The session has ended. |

The input that an `idle` session waits for includes user messages and tool confirmations. A session that was created without `initial_events` begins its life in `idle`.

The name `terminated` is easy to misread as "finished successfully". A session reaches it in two ways: an unrecoverable error occurs, or the session is archived. When the agent completes its work, the session goes to `idle` instead.

Being stateful also shapes data retention. Transcripts persist until you delete them, and Managed Agents sessions are not eligible for zero data retention (ZDR). The one exception is self-hosted Managed Agents under Legacy ZDR.